A cycling tour company is opening a second base, and its operations head must organize the new staff in the company's Qonto account. He wants to form a group for them, add a new hire, and retrieve an attached file.

The Qonto plugin in the Claude marketplace connects the account to Claude through Qonto MCP. For teams and memberships, its tools include `create_team`, `create_membership`, and `get_authenticated_membership`. The plugin also offers a `get_attachment` tool.

By their names, `create_team` fits the new group, `create_membership` fits the new hire, and `get_attachment` fits the file. He adds the plugin with "Add to Claude" on its listing, and Claude's actions then run with the access he already has in the Qonto app.